To shut Claude out of every external site in Claude Desktop's built-in browser while the default site policy is `allow`, an administrator can put `*` on the blocked list. That same entry has no effect when the policy is `block`. For individual sites, blocking `example.com` extends to `www.example.com` and to no further subdomains. These rules govern `builtinBrowserBlockedDomains` in Claude Desktop on 3P (third-party deployments), whose entries are formatted like the plain ones in `allowedEgressHosts` except that `$packageManagers` is not part of the format.